A freight dispatcher keeps a route board that he made with Claude, and he is tired of finding the right conversation each morning just to see it. He would like it in a window of its own, and a colleague on the night shift wants a copy. He also wonders what it could touch on his machine.

Claude's "Install as app" feature, announced on November 24, 2026 as a beta in Claude for Mac and Windows, covers these points. The route board is an artifact, a work output that Claude made. Once installed as a Mac or Windows app, it gets its own icon and opens in its own window instead of inside Claude. He can share it with others, including his colleague. The app needs his permission before it can interact with his computer, and he chooses how much to allow.